**Should I delete the duplicate text from my conversation history?**

*I'm fairly new to this. My chat app uses Resumable Messages, and after a refusal the fallback model rewrote text that users had already seen. It feels tidiest to strip the old version out of both the screen and the history I send. Is that okay?*

Strip it from the screen only. With Resumable Messages, in beta on the Claude API under the `resumption-2026-10-08` header, the model taking over a refused turn restarts, after the `fallback` block, any refused text that no tool result followed. The earlier copy should disappear from what your users see, but it must stay in `messages`. In practice, treat the display and the request history separately: filter the display, and send each complete block back as you received it.